Lucía's software consultancy starts a new client project every few weeks and likes to give each project a separate area in its Anthropic organization. She wants the project kickoff script to check which areas exist and then make the new one.

Workspaces are the resource for this, and the Anthropic TypeScript SDK exposes them as `client.organization.workspaces`. To see the existing ones, `list({ ...params })` sends GET /v1/organizations/workspaces and returns a `WorkspacesPage`. To make one, `create({ ...params })` sends POST /v1/organizations/workspaces and returns a `Workspace`. Both methods take a params object as their single argument, and both use the same path with different HTTP verbs.

```ts
// GET /v1/organizations/workspaces -> WorkspacesPage
const existing = await client.organization.workspaces.list({ ...listParams });

// POST /v1/organizations/workspaces -> Workspace
const workspace = await client.organization.workspaces.create({ ...params });
```